Verification on the whole-application path of Enterprise Frontier Safeguards (EFS), where one user profile covers a Claude Platform application, consists of two actions: sending test requests and checking your bucket for new objects. Its timing is fixed at both ends. It happens after the user profile has been approved, and it happens before the application sends real traffic.